When Anthropic's legal-clinic plugin for law school clinics went through its v2 rebuild, one skill for writing to clients was divided into two with narrower jobs, `/client-letter` and `/status client`. The old skill file remains in the claude-for-legal GitHub repository, labeled DEPRECATED, so that anyone migrating is pointed to the replacements. Because its frontmatter carries the setting `user-invocable: false`, a user cannot invoke it. That retained redirect is the skill named `plain-language-letters`.